A logistics startup keeps its shipment-tracking MCP server on a private network and wants a Claude agent to call it. The engineer has read that Claude Platform can route agent traffic into a private network, but isn't sure whether the capability is open to everyone.

The feature is MCP tunnels. A tunnel routes traffic to MCP servers running inside your private network. On Claude Platform, MCP tunnels are in research preview, and trying them requires requesting access through the form at https://claude.com/form/mcp-tunnels. The engineer's first step is to submit that request, ahead of creating a tunnel in the Claude Console.

The product matters too. Claude Enterprise has separate documentation, titled MCP tunnels in Claude Enterprise. A team working in Claude Enterprise should follow that material, while the startup, building on Claude Platform, uses the request form.